Two sibling services at a boat-rental marina call Claude from Python. The older one validates bookings with Pydantic v1 and the newer one with Pydantic v2. A developer fears that adopting the `anthropic` SDK 1.x means aligning them first.

Both Pydantic v1 and v2 remain supported in 1.x, so each service can upgrade as it stands. The environment work is a short list:

- Python must be 3.10 or later.
- The `anthropic` requirement is rewritten, for example to `anthropic>=1,<2`, and the lockfile is regenerated.
- An `httpx-aiohttp` pin is removed if it existed only for `DefaultAioHttpClient()`.
- `httpx2`, the fork of `httpx` that 1.x uses, is declared as `httpx2>=2.0` if a module imports it directly.
- `httpx` stays declared only if something other than the SDK uses it.

Nothing else about the environment changes, although call sites in the code may need their own edits.